**Q: If I compare my project against alternatives and one of them comes out ahead, the skill tells me to switch, right?**

Not automatically. In Anthropic's bio-research plugin, the scientific-problem-selection skill's Optimization Function Selection reference has you compare your project with two related ones in Phase 5 and then work through several questions. Which would be most impactful if they all work? Which has the best risk-adjusted impact? Are you pursuing the best option, and if not, why? On that last question the reference says there are sometimes good reasons for not pursuing the best option, and it names resources, expertise and timing.